Every month, Kwame's online candle store shows more in sales than ever reaches his bank account, and he suspects a bookkeeping mistake somewhere. He sells through Shopify.

The month-end-prep skill in Anthropic's Small Business plugin treats Shopify settlement reconciliation as a first-class leg of the close and calls it a common source of unexplained gaps. The trap is one of timing and amount: an order, its payout and its fees all land on different dates and in different amounts. Gross order value compared with a net payout will never tie, and that difference is not an error.

The skill's own example shows how the gap is accounted for:

```
Shopify: USD 38,400 in orders, USD 36,910 paid out, USD 1,490 in fees and refunds.
Payouts tie to the bank. Fees are coded to merchant fees.
```

Here the USD 1,490 between orders and payouts is fees and refunds.